**Choosing a Widget in the Tomorrow.io Weather MCP App**

The Tomorrow.io Weather MCP App, found in the Claude marketplace, answers questions with interactive widgets shown inside a Claude conversation. Which widget fits depends mostly on two things: how far ahead you want to look, and how many places you care about.

*You want to see several days ahead for one place.* The Weather Forecast widget gives current conditions together with a 6-day outlook, for any location.

*You want a quick read on the next day.* The Weather Summary widget is a short snapshot. It carries a 24-hour forecast written in natural language and sets today against yesterday.

*You are deciding whether to go outside.* The Air Quality Index (AQI) widget pairs current air quality with the weather, and the app's listing describes it as ideal for exactly that decision.

*You are weighing several cities by their weather.* Multi-Location Weather lays out current conditions side by side for up to 6 cities.

*You are weighing several places by their air.* Multi-Location Air Quality compares AQI across as many as 6 locations.

*You are concerned about wildfire.* The Fire Risk Index widget reports wildfire danger, expressed as the Fire Weather Index, along with wind conditions, and it covers up to 6 locations.

The number 6 appears in two senses here. For Weather Forecast it counts days of outlook, while for Multi-Location Weather, Multi-Location Air Quality, and Fire Risk Index it is the upper limit on the places shown together.